**Manual abstraction compared with Carta Healthcare's Lighthouse**

Clinical data abstraction means pulling the answers that clinical registries need out of medical records. Anthropic's case study of Carta Healthcare compares manual abstraction with Lighthouse, Carta's Claude-powered platform, at one large health system that abstracts over 22,000 surgical cases annually across 14 hospitals.

| Measure at this health system | Manual | With Lighthouse |
|---|---|---|
| Routine case | 30 minutes | 15-22 minutes |
| Complex case | five or six hours | 90 minutes |
| Annual labor | more than 11,000 hours | 3,667 to 6,050 hours saved |

Inter-rater Reliability (IRR), the data quality score that the case study reports, held consistently at 99% at this health system.

These single-customer figures are separate from the case study's general ones. For manual work in general, it says trained abstractors spend one hour per case on average combing through clinical notes and documents in the electronic medical record, stretching to five or six hours when a case is complex. It adds that a single health system might need to abstract more than 22,000 surgical cases per year, spending over 11,000 hours on them. The 30-minute baseline in the table belongs to the health system with 14 hospitals.

The headline results for Carta Healthcare as a whole are also reported separately. The case study says that with Claude the time needed for abstraction falls by up to 66% while data quality improves, and it lists cost savings on abstraction work as "+50%." It gives Carta's IRR scores as 98-99% and describes this as the healthcare industry's gold standard for data quality. One further result has no manual-time equivalent: the case study says Claude enabled Carta to process clinically complex questions that had been impossible to automate.